**My chat UI showed "Let me fix that for you" from Claude and marked the task complete. Was that premature?**

Yes, if the response had `stop_reason: "tool_use"`. With the text editor tool, that value means Claude is requesting an operation that your application still has to perform. One Messages API response can hold a `text` block explaining the problem and a `tool_use` block named `str_replace_based_edit_tool`. In Anthropic's syntax-error example, `claude-opus-5-6` described a missing colon and, in the same response, sent this block:

```json
{
  "type": "tool_use",
  "id": "toolu_01PqRsTuVwXyZAbCdEfGh",
  "name": "str_replace_based_edit_tool",
  "input": {
    "command": "str_replace",
    "path": "primes.py",
    "old_str": "    for num in range(2, limit + 1)",
    "new_str": "    for num in range(2, limit + 1):"
  }
}
```

Your code makes that edit and returns the result to Claude.